**I've used plenty of agent tools, and I assume send_message in the Toffu plugin can't touch my ad accounts by itself. Correct?**

Correct. In Toffu, the marketing plugin on the Claude marketplace, send_message hands a task to the Toffu agent for analysis, reports and drafts. The listing names four things it cannot do: change ad accounts, publish content, send messages or edit Toffu settings. Despite the tool's name, then, it does not send messages on your behalf. When the task leads to a proposed change, send_message returns that change as a draft. The user then applies it with a propose_* tool, which stores the change and returns a preview, followed by apply_change, which runs the stored proposal.